**Reading the number in a failed report**

Mateo, a DevOps engineer, submits a report through `/bug` in Claude Code and gets a message beginning:

```text
Couldn't send feedback (server returned 403: Access Forbidden)
```

He wants to know who produced the 403 and whether the words after it were written by Claude Code.

Both parts come from the feedback service. When `(server returned <status>)` follows `Couldn't send feedback` directly, the status is that service's response code. The service's own message comes after the code when one was sent, which is where `Access Forbidden` originates. If the service sent no message, Mateo would see only the status. Either way the report wasn't confirmed and should be treated as not received. If it keeps failing, he can file it at github.com/anthropics/claude-code/issues, a public tracker where code, transcripts and other confidential material must be left out.